# Code review: clearing group settings for one Plugin

The submitted script, written for a Claude Enterprise organization, calls the Claude Plugins API's Remove Plugin Installation Setting endpoint once for each RBAC Group in `GROUP_IDS`, all against one organization-owned Plugin:

```bash
for TARGET in $GROUP_IDS; do
  curl https://api.anthropic.com/v1/organizations/plugins/$PLUGIN_ID/installation_settings/$TARGET \
      -X DELETE \
      -H 'anthropic-version: 2026-10-21' \
      -H "Authorization: Bearer $ANTHROPIC_API_KEY" &
done
wait
```

**The trailing `&` has to go.** It launches every request at once. The targets differ, but the Plugin is the same, and each removal counts among that Plugin's installation-setting writes. The server processes simultaneous writes for a Plugin one after another and may reply to some with `503` and `x-should-retry: true` without applying them. Drop the `&` and the `wait` so that each call finishes before the next starts, and don't run other installation-setting writes for this Plugin alongside the script.

**No response is inspected.** A removal that got a 503 would pass unnoticed. Capture the status and headers of each call. On `503` with `x-should-retry: true`, sleep a second or two and resend that removal. Count a `404` on the resend as finished, since it means the setting no longer exists.

**Nothing paces the loop.** The limit is 60 requests per minute per organization. That allowance is not reserved for this endpoint: every Plugins API request that creates, changes, or deletes something draws on it. With a long group list, add a delay between calls and leave room for other writers in the organization.